Vaults are the credential stores of Claude Managed Agents (beta). They hold secrets for MCP (Model Context Protocol) servers so that the agent definition carries no authentication. The Anthropic PHP SDK uses a vault in three steps: create it, add a credential to it, and attach it to a session. Below, `$auth` stands for the credential's `auth` array, and `$agent` and `$environment` already exist.

```php
$vault = $client->beta->vaults->create(
    displayName: 'Alice',
    metadata: ['external_user_id' => 'usr_abc123'],
);

$credential = $client->beta->vaults->credentials->create(
    vaultID: $vault->id,
    displayName: "Alice's Slack",
    auth: $auth,
);

$session = $client->beta->sessions->create(
    agent: $agent->id,
    environmentID: $environment->id,
    asyncTools: ['type' => 'enabled'],
    vaultIDs: [$vault->id],
);
```